A Code tab session in Claude Desktop can start with neither the skills enabled on the developer's claude.ai account nor any plugin that Claude Desktop manages. Cowork (local mode) sessions on that computer lose those plugins as well. Claude Code's HIPAA settings example, in anthropics/claude-code, lists this among the things developers lose, and the managed setting responsible is `disableSideloadFlags`.